**`ClaudeAgentOptions` (Claude Agent SDK for Python)**

`ClaudeAgentOptions` assembles an agent's configuration in the Claude Agent SDK for Python. Its fields include `model`, `system_prompt`, `mcp_servers`, `allowed_tools`, `agents`, `hooks` and `permission_mode`. In the example below, `my_server` is an MCP server of custom tools, `researcher` is a sub-agent built with `AgentDefinition`, and `matcher` is a `HookMatcher` that wraps a hook.

```python
from claude_agent_sdk import ClaudeAgentOptions

options = ClaudeAgentOptions(
    model="claude-sonnet-4-6",
    system_prompt="You are ...",
    mcp_servers={"myserver": my_server},
    allowed_tools=["mcp__myserver__tool_name", "Task"],
    agents={"researcher": researcher},
    hooks={"UserPromptSubmit": [matcher]},
    permission_mode="bypassPermissions",
)
```